**Which key-attachment steps apply to me?**

*My encryption key is stored in one cloud, and my Anthropic Terraform provider block is set up for a different platform. I assumed I follow the instructions for wherever the key is hosted. Right?*

It's the other way around. With the Anthropic Terraform provider, the procedure for attaching an encryption key to a workspace is determined by the platform your provider block uses. Where the key lives doesn't decide it. Check whether the block targets the Claude API, Claude Platform on AWS, or Claude Models on Google Cloud (Anthropic managed), and follow that platform's steps.

One prerequisite is common to all three: grant Anthropic access to the key before you attach it to the workspace. Choose the key carefully, because an attached key can't be detached or replaced.